`WithOptions` in the Anthropic C# SDK v13 makes a copy of a Claude API client using a modifier. A credential passed in that modifier replaces the client's own, whichever kind the original was. Writing `AuthToken = token` is enough, and the companion `ApiKey = null` is no longer required. When the modifier passes no credential, the copy retains the client's credential, `BaseUrl` and `ExtraHeaders`, and this holds even if the modifier returns new `ClientOptions`.